**Q: Ctrl+X Ctrl+E won't open my editor from the dispatch input in `claude agents`. Which `Agents` action do I need to bind?**

There isn't one, so press Ctrl+G instead. In Claude Code's agent view, the dispatch input's external-editor shortcut isn't part of the `Agents` keybinding context. It follows the `Chat` context's `chat:externalEditor` binding, which is Ctrl+G by default.

The Ctrl+X Ctrl+E chord is also bound to `chat:externalEditor`, but bindings fire on single keystrokes in agent view, so that two-step sequence doesn't open the editor there. For a different key, bind a single keystroke in a `Chat` block of `~/.claude/keybindings.json`:

```json
{
  "bindings": [
    {
      "context": "Chat",
      "bindings": {
        "ctrl+e": "chat:externalEditor"
      }
    }
  ]
}
```